**My MCP server confirms that a token is genuine and unexpired. That's all the checking I need, right?**

It leaves out a required check. Under the Model Context Protocol (MCP) authorization specification (2026-07-28, HTTP-based transports), a protected server plays the part of an OAuth 2.1 resource server and MUST validate access tokens as OAuth 2.1 Section 5.2 describes. It also MUST confirm the audience, meaning that the token was issued specifically for this server, following RFC 8707 Section 2. A genuine token meant for some other service fails that check.

When validation fails, your response has to follow the error handling requirements in OAuth 2.1 Section 5.3. A token that is invalid or has expired MUST get HTTP 401.